`read:compliance_user_data` is the scope a Compliance Access Key needs for each local session endpoint in the Compliance API (Claude Enterprise only; local sessions run on users' machines). `GET /v1/compliance/apps/sessions/local` lists session metadata, `GET /v1/compliance/apps/sessions/local/{session_id}` fetches the metadata of one session, and `GET /v1/compliance/apps/sessions/local/{session_id}/messages` returns that session's transcript. Calls to these three count against the shared Compliance API rate limit alone. The second request budget applies to the remote session endpoints and not to them.